**On-call runbook: the Inference hooks circuit breaker has tripped**

Scope: the AI security server that returns allow or deny verdicts for a Claude Enterprise organization's Inference hooks.

**What the alert means.** Webhook failures attributable to the server went on long enough to trip the circuit breaker. Enforcement has stopped. Anthropic no longer sends governed requests to the server, and the organization's failure handling setting, which either blocks requests or lets them through uninspected, now applies to all of them.

**Step 1: confirm the trip.** Look in the Activity Feed for `inference_hooks_circuit_breaker_tripped`. Every trip produces a single such activity. Expect no per-request Inference hooks activities while the breaker stays tripped, because none are recorded during that window.

**Step 2: repair the server.** It has to return HTTP 200 with a parseable verdict inside the timeout.

**Step 3: watch for the recovery check.** Checks begin 3 minutes after the trip and arrive no more than about once a minute. Each is the synthetic prompt that **Test connection** uses, recognizable by a `source.application` of `config-test`. It has no user content and is signed like normal traffic, so verify it and answer it as usual, even on a server that handles only files.

**Step 4: read the outcome.** Either verdict counts as recovery: an allow or a deny resets the breaker and enforcement resumes. Another webhook failure keeps the breaker tripped, and Anthropic goes on checking.

**Manual path.** An Owner doesn't have to wait for a check and can switch **Enforce verdicts** on again at any time.

**Caution.** Ask whether an Owner has changed the Inference hooks configuration since the trip. Configuration changes by an Owner end the automatic checks, so waiting for the next `config-test` prompt may no longer restore enforcement.